An Owner or Primary Owner can share a design system with the organization if it isn't shared with everyone after moving from standalone Claude Design (claude.ai/design) to Claude. There is a precondition when that Owner didn't create the design system: the creator must first invite the Owner in the Share dialog, at the highest access level.